A cache read in Claude prompt caching serves input tokens from a stored prefix at a reduced price, and the reduction depends on the model. Expressed as a multiple of base input price:

| Models | Cache read price |
|---|---|
| Claude Fable 5.2, Claude Fable 5.1, Claude Mythos 5.2, Claude Mythos 5.1 | 0.025x |
| Claude Opus 5.6, Claude Opus 5.5, Claude Sonnet 5.6, Claude Sonnet 5.5 | 0.05x |
| Other models | 0.1x |

A cost estimate for cached traffic therefore needs the row for the model that actually serves the requests.